**Blocking URL-referenced images and PDFs for an organization**

To stop an organization's requests from referencing images or PDFs by web address, an admin changes one switch in the Claude Console and allows as much as an hour for it to take effect. URL sources are permitted until someone does this. Only three platforms offer the control: the Claude API, Claude Platform on AWS, and Claude Models on Google Cloud (Anthropic managed). It is distinct from the MCP connector, web fetch, and web search settings. The switch lives on the **Capabilities** page and is called **Allow images and PDFs by URL**.